Starting from the five models on Microsoft Foundry (hosted on Azure) and dropping Claude Sonnet 5.6, which Amazon Bedrock lacks, gives the models that every platform lists for Messages API classifier refusals (responses ending in `stop_reason` of `refusal` after a safety check declines the request). Amazon Bedrock (bedrock-runtime), Claude Platform on AWS, Claude Models on Google Cloud and Microsoft Foundry (hosted on Anthropic) remove nothing further. Four models remain: Claude Opus 5, Claude Opus 5.5, Claude Haiku 5.5 and Claude Sonnet 5.5.